A Claude prompt can break in production once real users begin sending inputs that the developer did not expect. That risk is significant when the prompt was checked with a single test and then judged finished. This test-once approach is the first of three common options after drafting a prompt, and engineers fall into it as a trap even when the application is a serious one.